While a crossword-construction assistant works out a tricky corner, its developer wants the model's deliberations to scroll along the bottom of the page. They opt in to Claude Managed Agents live previews in Python and wait for fragments that never come:

```python
stream = client.beta.sessions.events.stream(
    session_id=session.id,
    event_deltas=["agent.thinking", "agent.message"],
)
```

Both values are valid, but only `agent.message` produces `event_delta` events with incremental text. For `agent.thinking`, the stream emits a lone `event_start`, meaning that thinking has started. No deltas follow it, and the buffered `agent.thinking` event that concludes the preview carries no thinking content either.

What the page can do with this is show a status line such as "working on it" when that `event_start` arrives. The scrolling text has to come from the `agent.message` preview.